Top-level `cache_control`, known as automatic caching in the Claude Messages API, is the wrong tool for pre-warming the prompt cache. It places the breakpoint on the last block of the request. In a pre-warm request (`max_tokens: 0`), the last block is the placeholder user message, so the cache entry becomes keyed to the placeholder and the follow-up request does not hit it. Pre-warming needs an explicit breakpoint instead, with `cache_control` set directly on a content block such as the system prompt.